Claude Ship consists of three parts. Code Review was already generally available when Anthropic announced Claude Ship on November 23, 2026, while PR Steward and Claude Approvals were new agents released in beta. Working together, the three carry a pull request through review, fixes, and an approval decision, so teams don't have to manage each step manually. Anthropic cautions that Claude Ship uses AI and may miss bugs, security vulnerabilities, or other issues.